# Design note: backing a Claude Code trust message with an allowlist

**Goal.** Employees who install Claude Code plugins should see that IT has approved the internal marketplace, and they should be unable to install from other marketplaces.

**Message.** The managed-only string `pluginTrustMessage` puts the organization's own words into the plugin trust warning shown in the `/plugin` details pane. If it is left unset, Claude Code displays the standard warning by itself. Users who type `/plugin install` followed by `name@marketplace` or a git address see the text after the install succeeds, provided they run Claude Code v2.1.339 or later.

**Enforcement.** The message is text only, so the restriction comes from `strictKnownMarketplaces`. This managed-only allowlist is an array of marketplace source objects, and Claude Code applies it when a marketplace is added and when a plugin is installed, updated, refreshed, or auto-updated.

```json
{
  "pluginTrustMessage": "All plugins from our marketplace are approved by IT",
  "strictKnownMarketplaces": [
    { "source": "github", "repo": "acme-corp/approved-plugins" }
  ]
}
```

**Where to set the allowlist.** Setting `strictKnownMarketplaces` in the claude.ai admin console extends its reach: claude.ai then also applies it whenever someone in the organization adds a marketplace from a git repository on claude.ai.

**Optional addition.** To promote the approved plugins, name their marketplace in the managed `pluginSuggestionMarketplaces` array. Its plugins can then appear as contextual install suggestions in spinner tips and at the top of the `/plugin` **Discover** tab, based on each plugin's `relevance` declaration in its marketplace entry. The marketplace must be registered on the machine, with its source declared in the same managed settings.